Each bulk source of claude.ai project IDs for the beta project tag endpoints applies a different filter. **Export CSV** on the spend by project or tag page includes projects with spend in a period you choose, going back at most 30 days. The Claude Enterprise Analytics API includes projects with activity in the period requested, where activity means chat activity for classic projects. List projects in the Compliance API applies no such filter and returns every project.